**Q: Claude apps gateway, layered mode, user in two groups. Does the higher policy's deny list wipe out the lower one's?**

No. With `policy_mode: layered` in the `managed` block of `gateway.yaml`, deny-lists accumulate across every policy that matches the user, and so do hook arrays. In this example, a member of both groups is denied `WebFetch` and `WebSearch`:

```yaml
managed:
  policy_mode: layered
  policies:
    - match: { groups: [no-web] }
      cli:
        permissions: { deny: ["WebFetch"] }
    - match: { groups: [eng-contractors] }
      cli:
        permissions: { deny: ["WebSearch"] }
```

Under the default `first_match` mode, that user would get only the first group's policy, so the second group's deny rule wouldn't apply. Layered mode needs Claude Code v2.1.316 or later on every gateway replica.